A QA lead defined a Claude Code subagent named `code-reviewer`. Her team's prompts refer to it loosely, often as "Code Reviewer", and she keeps reminding people to copy the exact lowercase, hyphenated name so that the right agent is picked.

Claude Code 2.1.140, released May 12, 2026, relaxed this. The Agent tool takes a `subagent_type` value that names the subagent to use, and that release improved the matching to accept values regardless of case and separators. A value of `"Code Reviewer"` resolved to `code-reviewer`, despite the capital letters and the space in place of the hyphen. On 2.1.140 or later she can stop policing capitalization and separators in `subagent_type`. The tolerance covered those two kinds of difference, case and separators.